# Staying on Claude Opus 4.6: Bedrock notes for Python, Rust and Ruby

Models numbered 4.6 or lower don't support API version `2026-10-21` on Amazon Bedrock's `bedrock-runtime` endpoint. The latest Anthropic SDK sends that version by default, so such requests can return a 400 error.

**Python.** `pip install -U "anthropic[bedrock]<2"` installs the last major version before the change. With it, a client made by `AnthropicBedrock(aws_region="us-west-2")` can use compaction on demand, a beta named `compact-2026-09-04` that summarizes the conversation in `messages`. Call `client.beta.messages.create` with `model="global.anthropic.claude-opus-4-6-v1"`, `max_tokens=16000`, `betas=["compact-2026-09-04"]` and `compaction={"type": "summarize"}`, then print `response.stop_reason`. The SDK writes the `betas` list into the InvokeModel request body. Any other beta is sent the same way, with its own name and parameter substituted.

**Rust.** A default header, required for these models, sets the version on the client:

```rust
let client = bedrock::ClientBuilder::from_env()
    .region("us-west-2")
    .default_header("anthropic-version", "bedrock-2023-05-31")
    .build()?;
```

This code sits in a `#[tokio::main]` async `main` that returns `anthropic::Result<()>` and imports `anthropic::{platforms::bedrock, types::messages::{MessageCreateParams, MessageParam}}`. Credentials come from the default AWS providers. After building `params` with `MessageCreateParams::builder()`, send `client.messages().create(params).await?` and print `message.text()`.

**Ruby.** Keep the SDK on the version in use today and pin it where it is installed. After `require "anthropic"`, the request is:

```ruby
client = Anthropic::BedrockClient.new
message = client.messages.create(
  model: "global.anthropic.claude-opus-4-6-v1",
  max_tokens: 256,
  messages: [{role: "user", content: "Hello, world"}]
)
```

The reply's text is `message.content.first.text`.